An operations engineer's script fetches a Wolfram Alpha answer after Claude requests it, then prints the raw output to coworkers, who find it hard to read. She wants Claude to turn it into an answer. The Claude Cookbook recipe "Using the Wolfram Alpha LLM API as a tool with Claude" (April 3, 2024) returns the output in a second request with the Anthropic Python SDK, using `MODEL_NAME = "claude-haiku-5-5"`:

```python
response = client.messages.create(
    model=MODEL_NAME,
    max_tokens=2000,
    tools=tools,
    messages=[
        {"role": "user", "content": prompt},
        {"role": "assistant", "content": message.content},
        {
            "role": "user",
            "content": [
                {
                    "type": "tool_result",
                    "tool_use_id": tool_use.id,
                    "content": str(tool_result),
                }
            ],
        },
    ],
)
```

The three messages are the original prompt, Claude's first reply (`message.content`), and a user message with a `tool_result` block. `tool_use_id` carries the ID of Claude's `tool_use` block, and the same `tools` list is sent again.